A first-year teacher with little patience for technical talk asks Claude for a quick way to see who understood today's place-value lesson. When the materials arrive, the message mentions no file types and no review process. That follows the plain-language rule in the closing step of the `k12-check-for-understanding` skill, part of Anthropic's k12-teacher-skills repository.

The rule tells Claude never to mention formats, file names, templates, how the documents were made, or the verification and what it changed. The skill contrasts two wordings: *"Here's the check and a guide for reading the responses"* is the one to use, and *"I've written two HTML files."* is the one to avoid. It matches the skill's wider instruction that its machinery stays invisible and messages use a teacher's words.